# Assigning the work: a task ledger for your own certificates on a Claude Enterprise MCP tunnel

A team that brings its own certificates to an MCP tunnel in Claude Enterprise takes on tasks that need names next to them. The ledger below lists those tasks for the two options, "your own CA" and "your own server certificate". CA means certificate authority, the server certificate is the one for the tunnel stack's proxy, and the setup component is the part of the stack to which some tasks can be left.

| Task | Your own CA | Your own server certificate |
| --- | --- | --- |
| Create the CA | You | You |
| Add the CA in claude.ai | Owner or Primary Owner | Owner or Primary Owner |
| Hold the CA key | The deployment | Your own certificate system |
| Issue and renew the server certificate | The setup component | You |
| Replace the CA in time | You | You |

The first two rows are identical. In both options the setup component does not add the CA, so schedule time with someone who holds the Owner or Primary Owner role.

The middle rows carry the difference. Choosing your own server certificate puts the CA key in your certificate system and gives you a recurring duty to check and renew the certificate. No other option, including the setup token, makes you the issuer.

The last row would read the same in a column for the setup token. CA expiry is yours to handle under all three options, so that task needs an assignee regardless of the choice.